**A committed skill is missing from project threads**

Hana, a data engineer, committed a helpful migration skill to her repository's `.claude/skills/` folder. When she opens a thread inside a project, the skill isn't there, and the repository's MCP servers and hooks are absent as well.

This is how Claude Code self-hosted environments (public beta on Team and Enterprise plans) treat project threads. In a thread in a project, no repository's `.claude/settings.json` takes effect as project settings, and no repository's `.mcp.json` or skills load. The directory where the thread starts makes no difference.

To give those threads the skill, Hana asks the platform team to add it to the runner image. The runner, the process that executes sessions on company infrastructure, seeds the skills in its `~/.claude/` into each session's config directory. It takes that snapshot at startup, so a running host needs a runner restart.